Why would a short reply from the Claude API report so many output tokens? The count includes all of Claude's thinking, even though the response carries a summary at most. A related debugging question is whether thinking happened on a request, and part of that answer is the presence of `thinking` blocks in `content`. One usage field serves both questions by giving thinking's share of the output: `usage.output_tokens_details.thinking_tokens`.